**Q: I'm mostly interested in the people in my database. Which tools in Claude's ActiveCampaign connector deal with contacts, and is there anything for loading a lot of them at once?**

The ActiveCampaign connector's listing in the Claude marketplace names these contact tools:

- `list_contacts`
- `get_contact`
- `create_or_update_contact`
- `update_contact`
- `get_top_contacts`
- `get_contact_score_values`
- `list_contact_activities`

For bulk imports it names two more, `bulk_import_contacts` and `bulk_import_status_list`. Note that `create_or_update_contact` and `update_contact` are listed as separate tools. The listing gives these tools by name only, without parameters, and it counts contacts among the areas that the connector's 390+ tools cover, together with campaigns, automations, deals, and reporting.